**I'm scoping a progress panel for a Claude Managed Agents app. Before I design it, what can live previews actually feed into it?**

They can feed it assistant text from one thread, namely the thread that the connection is reading. Live previews are the `event_start` and `event_delta` events that a stream sends while the model generates, once you opt in with `event_deltas[]`. Four things are never previewed on that connection: tool use, tool results, MCP results, and activity on any other thread. A design that shows a tool call or its output filling in gradually can't be built on previews. For a subagent's text, open that subagent's thread stream as a separate connection with its own accumulator. Opting in to `agent.thinking` adds only a "thinking has started" `event_start`, with no deltas or thinking content.